**Q: I'm a patent agent who sometimes gets trademark and copyright questions. I heard ip-legal warns about more than losing privilege there. True?**

True. Beyond the privilege point, the cold-start-interview skill of the ip-legal plugin in Anthropic's claude-for-legal repository warns registered patent agents about UPL, the unauthorized practice of law. The skill defines this role as someone registered to practice before the USPTO who is not a licensed attorney. Its wording is: "If you're doing substantive non-patent IP work, you're also running a UPL risk — keep that work tightly scoped to research notes for an attorney, not client advice." On a trademark or copyright question, then, the skill's advice is to limit your work to research notes that go to an attorney instead of advising the client yourself.